**Q: I heard Claude can ask to run a command outside the sandbox. As the admin for our Claude Code setup, can I shut that off?**

You can. Set `sandbox.allowUnsandboxedCommands` to `false` in your managed settings, and Claude Code ignores Claude's requests to run a command unsandboxed.

```json
{
  "sandbox": {
    "enabled": true,
    "allowUnsandboxedCommands": false
  }
}
```

This doesn't put every command in the sandbox: some tools and commands still run unsandboxed, and developers can exclude more with `excludedCommands`. Watch native Windows as well, where Claude Code can't sandbox commands. If `failIfUnavailable` is `false` or absent there and `allowUnsandboxedCommands` is `false`, PowerShell tool commands don't run, except for some excluded commands.